**What triggers `first_message_rewritten`, and how do I tell Claude the date or environment changed without it?**

This Claude API preserved-thinking break means that the opening user message no longer matches what earlier `thinking` blocks were produced under. Causes include reassigning `messages[0]` after creation, rendering a context header (environment, instructions, session date) into it per request, and moving text out of a running conversation's opening message. The kind is `blocks_modified` or `blocks_removed`, often with `system` in `sections`, and `prefix_diff.py` prints:

```
messages[0] (user) content[j] changed at char N
```

Announce the context once and freeze it. When something changes, append a message describing only the delta. The exception is a file or stored memory that your user wouldn't expect Claude to trust: it goes only in a `tool_result` block, first version included.